Before a moving company's dispatchers start relying on a crew-assignment agent, its developer audits the short Python loop that drives it. The loop reads a Claude Managed Agents stream, matches on `event.type`, then on `event.evaluated_permission`, and covers only `agent.custom_tool_use` events (tools the client runs). Built-in and MCP tool calls that pause for approval need another branch, shown here as a plain condition. `approve` is a function the developer writes, and it should deny when the run is unattended.

```python
if (event.type == "agent.tool_use" or event.type == "agent.mcp_tool_use") and event.evaluated_permission == "ask":
    client.beta.sessions.events.send(
        session_id=session.id,
        events=[{
            "type": "user.tool_confirmation",
            "tool_use_id": event.id,
            "result": "allow" if approve(event) else "deny",
        }],
    )
```

Other gaps remain. The basic loop doesn't handle dropped streams or restarts, and it stops on a tool error or a failed send. If an interrupt closes a call before the tool starts, for example during approval, the tool still runs.